**Q: I was planning a single user profile for our reseller customer and switching workspaces per request, internal versus downstream. Does that work for Enterprise Frontier Safeguards?**

Use two user profiles instead, and record which is which. On Claude Platform, a customer who serves Claude to their own customers is split like this:

- **Internal use:** a user profile that the onboarding steps set up for this use only, with requests sent through a workspace that has Enterprise Frontier Safeguards (EFS) on.
- **Their own customers:** the other user profile, with requests sent through the workspace without EFS.

All the downstream customers together count as one customer without EFS, so they share that second profile and it stays unmarked. If Access Transparency is on for that workspace or your organization, ask your Anthropic account team before sending those requests.